# Running databases and containers in a Claude Code cloud session

Cloud sessions are Claude Code sessions that run on a VM configured by a cloud environment. They are available on Pro, Max, Ultra, and Team plans, and for Enterprise users whose seat includes Claude Code. These steps get a project's services running in one.

**1. Start PostgreSQL or Redis.** Both come pre-installed, and neither is running when the session begins. Tell Claude which one you need, and it runs the matching command:

```bash
service postgresql start
service redis-server start
```

**2. Start containerized services.** Docker is available, so ask Claude to run `docker compose up`. Whether an image can be pulled depends on the environment's network access level. Docker Hub and other common registries are on the default allowlist.

**3. Move slow pulls into the setup script.** The setup script is a Bash script that runs when a new cloud session starts, before Claude Code launches. It runs as root on Ubuntu 24.04, which lets `apt install` and most language package managers work. For large or slow images, add `docker compose pull` or `docker compose build` there. The environment cache then holds the images, and new sessions find them on disk.

**4. Guard the script's exit status.** A setup script has to exit zero. Otherwise the session either fails to start or starts without whatever the script failed to install. When a command is non-critical, append `|| true` so that an intermittent failure doesn't fail the script:

```bash
#!/bin/bash
docker compose pull || true
```

**5. Ask for the containers again each time.** The cache saves files and not running processes, so Claude has to start the containers in every session, even when the images are cached.